**Skills in Claude Code**

Skills give Claude domain expertise and reusable workflows inside Claude Code. A skill is a markdown file holding knowledge, workflows, or instructions. You can trigger one with a command of the form `/<name>`, such as `/deploy`, or Claude can load it automatically when it is relevant to the task. By default, skill descriptions load at session start and the full content loads only when the skill is used. Claude Code ships with bundled skills including `/code-review`, `/batch` and `/debug`, and you can create your own.